**Which key or service account sent this message?**

When a Safety Case on Claude Platform lists traffic from one of your applications, the message read tells you which credential was behind it, if Anthropic recorded a sender. A message from a service account carries that account's `service_account_id`, and the sender type is `service_account_actor`. For a message sent with a workspace key, you get the key's `api_key_id`, and the beta Safety Cases API labels the sender `api_actor`.